**Q: Hi! I'm putting together a little dashboard of our Claude connector setup. Is there one flag for moving files through connectors, and anything on whether people can ask for new ones?**

File movement is split by direction into two Booleans in the Compliance API's effective organization settings, returned by `GET /v1/compliance/organizations/{organization_id}/settings`. `connector_file_downloads_enabled` reports whether members can get files from connectors, and `connector_file_uploads_enabled` reports whether members can send files to connectors. Give each its own row.

Requests have their own field. `connector_requests_enabled` tells you whether members can ask for connectors that the organization does not have, and admins see it under the label "Let members request connectors".